**We reuse the same templates across the whole company. Does Docfarm do anything with results over time, or does it only report on each document separately?**

Docfarm's listing in the Claude marketplace claims that it goes beyond single documents: "Over time, your docs learn from what works." It describes three steps. The system identifies winning content, benchmarks that content across the organization, and then suggests smarter, higher-performing versions of the templates a team already has. This is Docfarm's own description of the feature, and it is framed as something that happens over time.